**Should my button's handler collect the user's Claude credentials and POST them somewhere?**

*First time adding Sign in with Claude. I assumed my server forwards the login.*

No. The user signs in on Claude's own page, and your job is to get their browser there. When they click your Claude sign-in button, the request reaches your back end, which replies with a 302 redirect to the authorization endpoint:

```text
https://auth.claude.com/oauth/authorize
```

At that address the user signs in to Claude and approves your app. The redirect URL carries a query string with your client ID, redirect URI, scopes, `state`, `nonce`, and PKCE code challenge, plus `response_type=code` and `code_challenge_method=S256`. Sign in with Claude is a Beta Service, so this endpoint can change during the beta.